**The test order for a workload authorization grant**

A workload authorization grant (beta, self-hosted Claude Managed Agents) is checked with sessions run in sequence before agents rely on it:

1. The allowed agent, with only the vault holding the `wag` credential.
2. The same agent with no vault.
3. An agent that the authorization server doesn't know.
4. The allowed agent, with a credential adding an existing scope it can't have.

The servers' logs are then searched for the last two sessions. A failure at any step calls for fixing the cause, waiting 5 minutes, and repeating every step in new sessions.